**Claude Code Desktop keeps mentioning a "device" when it tests my iOS app. Should I plug my iPhone into the Mac?**

Leave the phone unplugged. With the iOS Simulator pane, the public beta feature in Claude Code Desktop on macOS that shows your app beside the conversation, a "device" means a simulated iPhone or iPad rather than physical hardware. You manage these simulator devices with Apple's tools, and the place depends on your Xcode version. On Xcode 27, they're in Device Hub. On Xcode 26 and earlier, open **Window > Devices and Simulators**.